**Setting up Claude Code policy in Iru (Kandji) as a Custom Settings payload. Which file, which preference domain?**

Use `macos/com.anthropic.claudecode.plist` from the `examples/mdm` directory of the anthropics/claude-code repository, and enter `com.anthropic.claudecode` as the preference domain. The same plist and the same domain apply to a Custom Settings payload in Jamf. As supplied, the file encodes the minimal example `permissions.disableBypassPermissionsMode`, so adjust it to the managed settings you want to enforce. It is a community-maintained template that may be unsupported or incorrect. Test it on one Mac first and confirm that Claude Code's `/status` command lists the source under Setting sources, for example `Enterprise managed settings (plist)`.